**One Speed Number, One Quality Number: The Claude Code Team and Intercom Compared**

Step 1 in Anthropic's December 17, 2026 article "The path to an AI-native SDLC: where and how to start" concerns targets for the software development lifecycle (SDLC). Engineering, security, product and release must align on the same overall targets and desired outcomes, the authors write, or teams can start working at cross purposes. Stage-specific goals are allowed, but overall targets help focus effort and scope.

The recommended method is to pick two numbers. The speed number identifies the bottleneck. The quality number ensures that added speed doesn't come from reducing the integrity of the final output. The article describes two organizations that paired such measures, in what it calls slightly different ways.

| | Claude Code team (Anthropic) | Intercom |
|---|---|---|
| Speed side | Most pull requests (PRs) merge with at most one person involved, counting the author | Averaged PRs merged for everyone in R&D |
| Quality side | No increase in reverts or incidents | Downtime from breaking code changes |

The Claude Code team's speed target concerns how many people a PR involves, while Intercom's metric counts merged PRs averaged across R&D. On quality, the Claude Code team watched reverts and incidents, and Intercom watched downtime.

The article also reports results for the Claude Code codebase. From June to September, merged PRs more than doubled, and the share that had to be reverted fell by more than 40%.